# Migration log: one afternoon on Claude API Go SDK v2

*Notes from moving a Managed Agents service to Go SDK v2, which uses API version 2026-10-21.*

**13:10.** The interrupt handler calls `BetaManagedAgentsEventParamsOfUserInterrupt`, which v2 does not have. Its sole argument was `type_`, and required one-value fields are constants now. I replaced the call with a union literal whose field points at an empty struct:

```go
anthropic.BetaManagedAgentsEventParamsUnion{
	OfUserInterrupt: &anthropic.BetaManagedAgentsUserInterruptEventParams{},
}
```

Three other constructors went away for that reason and take the same kind of fix: `BetaOutputBehaviorParamOfCreateNew`, `BetaManagedAgentsCredentialNetworkingParamsOfUnrestricted` and `BetaManagedAgentsMultiagentRosterEntryParamsOfBetaManagedAgentsMultiagentSelfs`.

**13:40.** The event loop referenced `anthropic.BetaManagedAgentsAgentMessageEventTypeAgentMessage`. It now reads `case "agent.message":` under `switch event.Type`. One of our own struct fields was declared with the deleted enum type, so it became `constant.AgentMessage`; `constant.ValueOf[constant.AgentMessage]()` supplies the value.

**14:15.** Go reported `unknown field` for `OfBetaManagedAgentsMultiagentSelfs`. We run the latest SDK version, which trims a stray `s` that older v2 versions retain, so the field is `OfBetaManagedAgentsMultiagentSelf`. On an older v2 version the correction would run the opposite way. The other Managed Agents names in their latest spelling are `OfBetaManagedAgentsAgent`, `OfBetaManagedAgentsAdvisor`, `OfBetaManagedAgentsAgentWithOverrides` (older: `OfBetaManagedAgentsAgentWithOverridess`) and `OfBetaManagedAgentsModelConfigEffortBetaManagedAgentsEffortLevel` (older: `OfBetaManagedAgentsModelConfigsEffortBetaManagedAgentsEffortLevel`). Only the agent and advisor fields have constructors named after them in v2, and those lose the `s` as well.

**14:50.** I changed `OfContainers` to `OfContainer` everywhere and had to undo part of it. The singular applies to the beta unions in the latest version, where v2 offers no matching constructor. `MessageCreateParamsContainerUnion` was never renamed and still wants `OfContainers`.